Signing in to QuickDesign from a terminal happens once and is completed in a web browser. It is the first step in the quick-start list that the QuickDesign skill gives Claude, ahead of the commands for image edits, Seedance video generation and subtitles. The browser-based login is launched with this QuickDesign CLI command:

```bash
quickdesign auth login
```